Claude for Manufacturing's `onboarding` skill is meant for a first session with the plugin, and it is also triggered later by plain requests. Its description lists phrases such as "set us up," "get started," "configure the plugin," "which of our systems can you reach," "here are our documents," "our shifts changed," "we added a plant," "update our labour rate," "change our margin" and "reconfigure." Several of these describe changes at a plant that is already set up, so the skill handles updates as well as the initial run.